**Additional checkpoint lines and unknown signature lines in the transparency log**

Additional lines can follow the root hash in a checkpoint, the signed note of the Compliance API's Access Transparency transparency log (beta). A verifier ignores the ones it does not understand, although the signature still covers them. Signature lines, which come after the blank line, have their own skip rule. A verifier ignores any signature line whose name is not its origin (`axt.anthropic.com/<organization UUID>`), and any signature line whose key hash, the 4-byte key selector, it does not hold.